**Restarting the terminal so Claude Code uses your default model**

Getting future Claude Code terminal sessions to open on your chosen model involves more than editing a file. After you append the export line and apply it with `source ~/.zshrc` (zsh) or `source ~/.bashrc` (bash), quit the terminal fully and launch it again. Running `claude` in that new session starts Claude Code on the model you assigned to the `ANTHROPIC_MODEL` environment variable, and it remains the default for later terminal sessions.